**Where `2026-10-21` and `managed-agents-2026-04-01` go when listing vault credentials**

Two dated values appear in Anthropic's example calls that list the credentials in a vault through the Claude API's beta List Credentials endpoint (`GET /v1/vaults/{vault_id}/credentials`). The version string `2026-10-21` travels in the `anthropic-version` header. The beta name `managed-agents-2026-04-01` travels in `anthropic-beta`, which takes an array of beta names. A workspace identifier, given as a string, has its own header, `anthropic-workspace-id`. The endpoint marks each of these three headers as optional.

```bash
-H 'anthropic-version: 2026-10-21' \
-H 'anthropic-beta: managed-agents-2026-04-01'
```